**Q: Besides the confidence claims, what descriptive details does the Claude Security plugin keep about a fix it wrote? I'd like to know what ran and what got looked at.**

The Claude Security plugin for Claude Code keeps those details in `patches.json`, its fix record. A unit with status `patch_written` carries `summary`, one line giving the root cause and what the change does. It also carries `tests_run`, the verifier's verbatim test commands, or "none possible: …". The third field, `reviewed_paths`, is the verifier's `REVIEWED_PATHS` in name-status form.

```json
"summary": "The export endpoint interpolated the user-supplied table name into SQL; the patch binds it against the allowlist of exportable tables instead.",
"tests_run": "python -m pytest tests/ -q (41 passed)",
"reviewed_paths": ["M src/export.py"]
```